A publishing house runs one Slack workspace per imprint under a single company umbrella. One imprint belongs to a joint venture that connected its workspace to its own Claude organization. The house's developer needs to know which workspaces her tooling may manage.

Slack calls this umbrella an Enterprise Grid: several workspaces grouped under one company. In the Claude Tag API, a beta limited to Claude Enterprise organizations, an organization with an active connection to a Grid also owns every workspace in it that no other organization has connected. The joint venture's imprint is therefore outside her reach, and it returns the same `404` as a workspace that doesn't exist. The other imprints are hers while the connection stays active.

She shouldn't look for a Grid object to fetch. The Grid itself isn't a resource of this API and has no ID in it.